**Storing an OAuth login for an MCP server (Claude Managed Agents, Ruby)**

Suppose an agent must reach Slack's MCP server with an OAuth token that expires. In Claude Managed Agents that token goes into a vault, the store for MCP credentials. The credential's `auth` hash records the server as `mcp_server_url: "https://mcp.slack.com/mcp"`, the token as `access_token: "xoxp-..."`, the expiry as `expires_at: "2026-04-15T00:00:00Z"`, and refresh details in a nested `refresh` hash. The value that identifies this kind of credential is `type: "mcp_oauth"`, and the Ruby SDK submits the hash through the `auth:` keyword of `client.beta.vaults.credentials.create`.